To stop teammates from choosing the wrong processing location, the lead of a bakery ordering assistant wrote a lint rule that scans the code for Claude calls. Scripts kept outside the repository slip past it.

A workspace setting on the Claude API enforces the rule on the server side. `allowed_inference_geos` restricts which inference geos, the geographies where model inference runs, a workspace can use. When a request's `inference_geo` parameter names a value outside that list, the API returns a 400 error. With only `"us"` allowed, a stray script sending `inference_geo="global"` to `claude-sonnet-5-6` is rejected wherever it lives.

The list can be changed on the Data residency page of the Claude Console or through the Admin API. The workspace's `default_inference_geo` has to be one of the allowed values. On Claude Models on Google Cloud (Anthropic managed), every workspace allows all geos and the setting is read-only.